**Worked Example: Shortlisting a Claude Service Partner with AWS Expertise**

A company that runs its systems on AWS (Amazon Web Services) wants outside help to introduce Claude to all of its teams. Its technology lead builds a shortlist as follows.

**Step 1: Open the directory.** The lead goes to claude.com/marketplace/service-partners, the Service partners page of the Claude marketplace. The page offers certified experts who can be brought in to roll Claude out across an entire organization, and it counts 420 partners.

**Step 2: Read the labels.** Listings fall into one of three tiers: Global Premier, Preferred or Select. A partner may also be marked "Reseller."

**Step 3: Look for AWS in the descriptions.** Two Preferred partners mention it. Caylent says it is an AWS Premier Tier Services Partner and an AWS Managed Services Provider, as well as an Anthropic Preferred Services Partner. By its own account, it joins Anthropic and AWS expertise with proprietary accelerators and an agentic delivery system. Classmethod is a Japanese cloud integrator whose expertise covers AWS, big data, mobile and AI, and whose services are consulting, design and development.

**Step 4: Note the differences.** Classmethod's listing carries the Reseller label next to Preferred, while Caylent's carries Preferred alone. The words "Premier Tier" in Caylent's description refer to its AWS status, which is separate from the directory's Global Premier tier.

**Result.** The lead records both firms as candidates and continues through the full list of 420 for others.